**`annotations` and `metadata` on `AskUserQuestion`**

`annotations` and `metadata` are optional fields of Claude Code's built-in `AskUserQuestion` tool in the Python Agent SDK. `annotations` holds per-question extras from the user, keyed by question text. A value can contain `preview`, the preview content of the selected option, and `notes`, free-text notes on the selection. `metadata` is an input for analytics data and is never displayed to the user.

```python
{
    "annotations": dict[str, dict] | None,  # each value may carry "preview" and "notes"
    "metadata": {"source": "remember"},
}
```